An operations manager watches the agent write a summary file during a demo, yet nothing appears for her to download. Her own uploaded spreadsheet is still listed.

In the assistant-ui × Claude Managed Agents quickstart (anthropics/claude-quickstarts), the first thing to check is this call, which lists the files a session has produced:

```
files.list({ scope_id })
```

Listing by `scope_id` is newer than the rest of the API and may not be enabled on every organization. When it isn't, uploads still show but outputs won't, so download chips (the download links for produced files) never appear.

The app degrades quietly. `lib/managed-agents/session-files.ts` catches the failure and still returns the mounted uploads. The download restriction holds as well: anything outside the session's file set stays refused.